# How to exempt a folder from Claude Code's read block

Suppose you run Claude Code with `permissions.blockReadsOutsideWorkingDirectories`, which makes the file tools refuse reads outside your working directories, and Claude needs reference material in `/opt/shared/reference-docs`. You want that folder readable, but you don't want it to become a working directory. The setting for this is `permissions.blockReadsExemptPaths`, available in Claude Code v2.1.315 or later.

**1. Collect absolute paths.** The key takes an array of absolute paths to local files or folders, and it is unset by default. Where a path is a symlink, write down two entries: the link and its target.

**2. Pass the key from the host.** Its scope is Host only, meaning it takes effect only through the `--settings` flag, the Agent SDK's `settings` option, or the SDK's `applyFlagSettings()` method. This command enables the block and exempts the folder in one go:

```bash
claude --settings '{"permissions":{"blockReadsOutsideWorkingDirectories":true,"blockReadsExemptPaths":["/opt/shared/reference-docs"]}}'
```

**3. Confirm the session type.** The exemption does nothing when you use the `--restricted` flag. It is also without effect in a background session on v2.1.323 or later.

**4. Review your permission rules.** An exempt path is simply taken out of the block. When a file tool reads it, your permission rules and permission mode decide what happens.

Keep in mind that the exemption concerns the file tools alone. What a sandboxed command can read is unchanged by `blockReadsExemptPaths`.